Platform engineer Yusuf supports colleagues who work in different ways: some launch `claude --worktree` in a terminal, some let subagents edit in isolated copies, and some run parallel sessions in the desktop app. He assumed each group needed its own method for getting `.env` into new checkouts.

One file serves all three. `.worktreeinclude`, placed in the project root, lists gitignored files for Claude Code to copy into a new worktree, a separate working directory with its own branch. It applies to every worktree Claude Code creates with git: `--worktree` worktrees, subagent worktrees, and parallel sessions in the desktop app.

The exception is a project that uses a `WorktreeCreate` hook, which replaces Claude Code's default `git worktree` logic entirely. One of Yusuf's teams has such a hook to place worktrees in a different location, so that team copies the files inside the hook script.